Conflicting numbers for a pitch deck slide are settled by a priority order: figures explicitly supplied in the task files come first. Anything pulled from elsewhere, whether a web search or an external document, has to be flagged to the user. The discrepancy itself should be documented explicitly, with a footnote explaining why a given data source was chosen. Claude receives these four instructions from the error-handling guidance of the pitch-deck skill in Anthropic's financial-services repository on GitHub.